Cleanup that runs whether or not a Claude API call throws is the reason the span-wrapping pattern for the Anthropic PHP SDK uses `try` and `finally`. Before the `try`, you fetch a tracer through `OpenTelemetry\API\Globals`, start a span and activate it. The SDK call sits in the `try` so that its spans nest under yours. In `finally`, two calls close things out: `$scope->detach()` and `$span->end()`.

```php
use OpenTelemetry\API\Globals;

$tracer = Globals::tracerProvider()->getTracer('my-service');
$span = $tracer->spanBuilder('summarize_issues')->startSpan();
$scope = $span->activate();

try {
    $message = $client->messages->create(
        maxTokens: 1024,
        messages: [['role' => 'user', 'content' => 'Hello, Claude']],
        model: 'claude-opus-5-6',
    );
} finally {
    $scope->detach();
    $span->end();
}
```